**Questions and answers: who is left out, and when Common Room's contact-actions skill holds back**

*Why is a contact who matches the signal missing from the preview?*
In a filter run, meaning a run built on a segment, filter or signal, the contact-actions skill in the Common Room plugin tells Claude to add four exclusions unless the seller says otherwise. Customers are removed for net-new outreach, and teammates are removed. Unreachable contacts go as well, which means those with no email for a sequence or no phone for a call list. Contacts sent to a sequence in the last 30 days are dropped where the workspace exposes that as a filter. Claude is to list the exclusions it added.

*What if the workspace can't express one of these as a filter?*
The instruction is to say so openly instead of skipping the exclusion in silence.

*How are opted-out contacts treated?*
The skill states that they are left out of every audience. They won't appear in previews, and they can't be enrolled, added to a call list or exported.

*Can an audience be too large or too small?*
A preview showing more than 1,000 matches has to be narrowed, because the action would refuse the run. When fewer than 5 contacts match, Claude offers to widen the filter.

*Why would Claude stop at the destination step?*
Normally it recommends one destination and gives its reason. If the action category isn't allowed in the workspace, though, the skill says to stop. The setting is under Settings > OAuth clients > Allowed actions, where a workspace admin can allow the category.